A desktop task that spans multiple applications simultaneously, or that runs in niche software, might complete less reliably when Claude performs it. The model, whether Claude Sonnet 5 or another supported one, might pick the wrong tool or attempt a step nobody anticipated. Careful prompting is the recommended response for complex requests. These tool selection limits apply to the computer use tool on Claude Platform.